Activating GitHub Actions debug mode has a side effect for workflows that run Claude Code: full JSON output is shown, and that output may expose secrets. The cause is an input that normally defaults to `'false'` but is switched on automatically in debug mode. That input is `show_full_output`, part of the Claude Code Base Action.